**I summed every user's Claude Tag numbers and came up short of the summary total. Shouldn't they match?**

No, they aren't meant to reconcile. In the List User Activity response (`GET /v1/organizations/analytics/users`, Claude Enterprise plan, `read:analytics` scope), `claude_tag_metrics` reports Claude Tag activity in Slack only for a user who has linked a Claude account. Slack users without a linked account contribute solely to the Claude Tag counts in `/summaries`, so adding up the per-user rows will not reproduce those counts. Also handle the case where the field is missing altogether: on deployments that do not offer Claude Tag reporting, `claude_tag_metrics` is omitted from the response.